Although method names such as `searchWithGmailQuery` are camelCase, the emails that this search returns are read with snake_case names in the email-agent demo's TypeScript action templates (`anthropics/claude-agent-sdk-demos`). A handler, the function behind a one-click chat action, that needs the sender reads `from_address`. The body comes from `body_text`, the time of arrival from `received_at`, the identifier for labeling or starring from `message_id`, and the subject line from `subject`.

```typescript
const text = `${email.subject} ${email.body_text}`.toLowerCase();
const isVIP = vipDomains.some(domain => email.from_address.includes(domain));
```